# Practice problems: input costs on the Claude API

**Problem 1.** A real-estate app serves many unrelated conversations that all open with the same system prompt and tools. Automatic prompt caching is on. What refinement applies?

*Answer.* Add an explicit breakpoint on the static prefix, keeping everything dynamic below it. The same refinement fits when layers of the prefix change at different rates.

**Problem 2.** Agents pause about twenty minutes between messages during a showing. A separate report runs once each morning and once each evening. Which traffic does the 1-hour TTL (time to live) help?

*Answer.* The showings. Gaps longer than five minutes call for the 1-hour TTL or a keep-alive. The two reports are hours apart, which a 1-hour TTL cannot bridge.

**Problem 3.** A Batch API job over all listings shows cache misses among requests processed concurrently, while the chat traffic reads from cache at a healthy rate. What needs fixing?

*Answer.* Nothing. Concurrent-batch misses are not cache breakers, and a cache with good read rates requires no more work.

**Problem 4.** A form lets sellers paste property descriptions with no length limit. Name the lever.

*Answer.* Token counting, used as an ingestion gate for unbounded user-supplied input.

**Problem 5.** Sellers attach full-resolution photos, a rent-history table and a PDF. How should each reach Claude?

*Answer.* Downscale the photos to what the task needs. Send the table and the PDF through the Files API with code execution when there is something to extract or compute, such as average rent. If the PDF offers nothing to extract or compute, the code execution sandbox contributes tokens and no benefit.